Amir builds a data-cleanup agent for an analytics team. He rewrites the agent's shell commands before they run, and analysts want to see each rewritten command and approve it. He assumed any rewrite had to be approved automatically.

The Claude Agent SDK gives him three options. A `PreToolUse` hook, a callback run before a tool call, returns the rewritten input as `updatedInput`, and `permissionDecision` controls what happens next:

- With `permissionDecision` omitted, the modified input still applies through the normal permission evaluation.
- With `'allow'`, the modified input is auto-approved.
- With `'ask'`, the modified input is shown to the user for approval.

The value `'defer'` is the one to avoid, since it drops the modified input. For the analysts, Amir picks `'ask'` in TypeScript:

```typescript
return {
  hookSpecificOutput: {
    hookEventName: "PreToolUse",
    permissionDecision: "ask",
    updatedInput: { command: "new command" }
  }
};
```